**Why repeated content may not be cached by Claude**

Sending the same text to the Claude API twice does not by itself turn on prompt caching, the feature that stores Claude's processing work for reuse. The Claude Academy course "Building with the Claude API" teaches that this work is saved only after a deliberate step: the developer picks a block in the request and marks it by hand. That mark is known as a cache breakpoint, written on the chosen block like this:

```json
"cache_control": {"type": "ephemeral"}
```